**Q: I manage our laptop fleet and I'm new to Claude. Once staff link their computers through the desktop app, what can I actually lock down from my side?**

The Claude desktop app has a device policy that you set through your device management (MDM) tool. On managed computers, the policy:

- limits which folders can be connected
- disables local MCP servers and extensions that users add themselves
- can require sign-in to your organization
- can turn off computer use, the beta feature that lets Claude use a person's computer through Claude Desktop

These controls matter for the new unified Claude experience on Enterprise plans (Chat and Cowork unified), where members can optionally link their computers through the desktop app so that Claude can work with local folders, local MCP servers, and applications.